`expiresInSeconds` sets when a file in the Claude Files API expires, but expiry is not a guaranteed-deletion control. The parameter, found on `FileUploadParams` in the Anthropic Java SDK (2.56.0 or later, no beta header), takes 3,600 to 7,776,000 seconds. After that time a message referencing the file fails, which should not be read as a promise that the file's data has been deleted.